**MCP's core primitives**

The Model Context Protocol, abbreviated MCP, has three core primitives: tools, resources, and prompts. These primitives connect Claude to external services. MCP is named alongside the API and Claude Console as part of how developers go from first call to production on Claude Platform. All three primitives are taught in the Claude Academy course Introduction to Model Context Protocol, which uses the Python SDK.